**Q: I heard Carvana had Claude Tag study the chatbot it was replacing. Is that true, and how long did it take?**

It's true, and it took a week or two. A member of the Pathfinders, Carvana's internal testing group, pointed Claude Tag, Anthropic's Slack-based AI agent, at the outgoing chatbot with a single instruction: "Watch all of the answers from that chatbot, which has skills to do the work, and pick up all the things you need to pick up in order to replace it." According to Anthropic's case study, Claude Tag spent that week or two working through the old bot's output, and the team switched over soon after. The migration off Carvana's homegrown bot was therefore itself a job done by Claude Tag.